Two bug tickets sit side by side on the board of a farm advisory service that answers crop disease questions by text message. One reports replies with nothing in them. The other reports replies that quit after a few sentences. The team assumes two separate causes.

A single mechanism on Claude Platform can produce both. Safety classifiers are checks that run on requests and on responses. When one of them declines, the Claude API sends back a refusal, which is an ordinary response and not an error. It ends either before any output, leaving no answer at all, or partway through, leaving only part of one.

To find out whether the tickets share this cause, the team looks at `stop_reason` on the affected responses. The value `refusal` marks a classifier decline, and the `stop_details` object explains it.